**Sending an organization invite from the command line**

An administrator who wants to invite a colleague from a terminal needs one curl command, with an API key stored in `ANTHROPIC_API_KEY`, the colleague's email address and a role.

```bash
curl https://api.anthropic.com/v1/organizations/invites -H 'Content-Type: application/json' -H 'anthropic-version: 2026-10-21' -H "Authorization: Bearer $ANTHROPIC_API_KEY" -d '{"email": "user@example.com", "role": "user"}'
```

What this command reaches is Create Invite in the Claude API. It returns a 400 error with the code `already_member` when the address belongs to a user already in the organization, and `invite_already_exists` when a pending invite for that address is on record.